`organization_id` is marked optional on Get Plugin Marketplace (`GET /v1/organizations/plugin_marketplaces/{marketplace_id}`), yet one kind of key cannot skip it. A key with no organization of its own must always pass this query parameter, which names the organization to read as a UUID or an `org_`-prefixed ID. The endpoint belongs to the Claude API's beta Plugins API, available to Claude Enterprise organizations only and not to those with HIPAA readiness enabled.